When a Claude Desktop problem on a Claude for Government device has no listed fix, the administrator may want help from the agency's Anthropic representative. Claude Desktop can supply something to send along: a bundle generated by its diagnostic report. Look through the bundle's contents before passing it to the representative.